Roughly 93 endpoints are described by the older of Zoom's official API specifications, fewer than the roughly 103 in the v2 spec. The Zoom plugin for Claude reports this figure in its OpenAPI reference (GitHub repository anthropics/knowledge-work-plugins) and labels the file both legacy and deprecated. Anyone looking for it will find a Swagger 2.0 JSON document in github.com/zoom/api-v1: the Zoom API v1 specification.